**Before I build on it: is the Claude API call that fetches a role by ID still beta? I'd also like to know what type of object comes back.**

Yes, treat it as beta. Get RBAC Role, `GET /v1/organizations/rbac_roles/{rbac_role_id}`, sits among the beta organization endpoints of the Claude API reference. The return type reflects that status in its name: a successful call gives you a `BetaRBACRole` object describing the RBAC Role whose ID you passed as `rbac_role_id`.

One more condition matters for planning. The RBAC Roles API, which includes this endpoint, is available only to Claude Enterprise organizations.